Reading back the Claude Code managed settings that a single RBAC (role-based access control) Group has takes one GET request in the beta Claude API. The caller puts the group's ID in place of `{rbac_group_id}` in `/v1/organizations/claude_code/managed_settings/rbac_groups/{rbac_group_id}`. In the API reference, this retrieval call goes by the name Get RBAC Group Claude Code Managed Settings.